`policy_attestations` and the `platform-efs-attestation-2026-11-05` beta don't change between programs. A platform on Claude Platform sends the same two things when it marks a user profile as eligible, whether the end customer will get Enterprise Frontier Safeguards (EFS) or zero data retention (ZDR). Since the mark is common to both, the status of a ZDR customer is found in `programs.efs.status` (`Programs.Efs.Status` in C# and Go), even though the field name refers to EFS.